To send Claude a message by voice, a user clicks the microphone button in the chat, speaks, and watches the words appear as text in the message box. The Enter key then submits the message. This way of entering text is called dictation, and if the button can't be located, asking Claude how to turn dictation on is the suggested step.